Rasheed runs his company's inventory API and can open it from his office laptop without trouble. When colleagues ask Claude to query it from Slack, though, Claude reports HTTP 502 with the reason `upstream request failed`.

The API's gateway is connected through Claude Tag's federated agent access, and this error means Claude got no answer from the host it called. Working on the office network doesn't prove that Claude can reach it. Rasheed checks three things for the gateway or API:

* Its host name resolves in public DNS to a public IP address.
* Its TLS certificate hasn't expired, matches the host name, and comes from a public certificate authority.
* It's running and accepts traffic from Anthropic.

The failed request might have arrived despite the missing answer, so if it changes data, he checks his logs before asking Claude to retry.